# Design Note: Record Claude's Knowledge Cutoff per Model Version

**Context.** A team keeps an internal reference that tells colleagues how current Claude's training data is. The first draft held a single date labeled "Claude." This note explains why the reference should hold one date per model version.

**Why one date fails.** A knowledge cutoff is the date up to which a model's training data runs, and it belongs to the individual model. Although Anthropic updates Claude's data constantly, every model has its own cutoff. The spread can be wide: Claude Opus 3 ends at August 2023, while Claude Haiku 4.5 ends at July 2025.

**Why one date per family also fails.** The Fable family spans two cutoffs. Claude Fable 5 was trained on data up until January 2026, and Claude Fable 5.1 and Claude Fable 5.2 were both trained on data up until June 2026. Within the Opus family, Claude Opus 4.7 and Claude Opus 4.8 reach January 2026, well past the August 2023 cutoff of Claude Opus 3.

**Why the date cannot be guessed from the version number.** A higher version does not always carry a later cutoff. Claude Opus 4.8 matches Claude Opus 4.7, and Claude Fable 5.2 matches Claude Fable 5.1. Models in different families can also coincide, as Claude Sonnet 5 and Claude Fable 5 do at January 2026.

**Decision.** Each entry in the reference lists the full model name, including its version, beside that model's cutoff month and year.